Sonatype Guide is a plugin listed in the Claude marketplace. It connects Claude Code to Sonatype's software supply chain intelligence platform, and the link between the two is made via MCP. The marketplace listing describes the plugin as an MCP server for software supply chain intelligence and dependency security analysis, meaning the examination of the packages that a project depends on for security problems.